`client.beta.organization.federation` groups two Claude Admin API resources for workload identity federation in the Python SDK. `federation.issuers` maps to `/v1/organizations/federation_issuers`, and `federation.rules` maps to `/v1/organizations/federation_rules`. Each has `create`, `list` and `archive`, and each needs an `org:admin` OAuth bearer token rather than an API key. The `ant` CLI list commands look like this, with `create` and `archive` in the same position:

```bash
ant beta:organization:federation:issuers list
ant beta:organization:federation:rules list
```